**Filling in the ZDR column for the memory tool**

*I'm writing a comparison table of Claude API tools for our team wiki. For the memory tool, can I put a plain "yes" under ZDR?*

Put "eligible" and add a footnote. The memory tool is eligible for ZDR (zero data retention), but restrictions apply to Covered Models, so an unqualified "yes" would drop an exception that readers need to see.

A second note is worth adding about the memory files themselves. Storage for this tool is client-side: Claude requests file operations, and your application runs them on your own infrastructure. Data retention for those files is consequently under the developer's control. A complete cell might read, "Eligible; restrictions for Covered Models; we control retention of memory files."